A chip-design team's assistant launches circuit simulations as separate processes. On Monday morning, a simulation from Friday was still eating CPU on the server, long after the assistant had been shut down.

The assistant uses async tools on the Messages API, answering slow calls with `status: "running"` and sending the outcome later. The API measures no timeout and doesn't report which calls are running, so controlling the work is the application's job. Two rules apply. Give the work a time limit so that every call ends. Make it stop, child processes included, when the application signals a stop. In Python, a `threading.Event` can carry the signal:

```python
import threading

stop = threading.Event()

def simulate(circuit: str) -> str:
    if stop.wait(timeout=10):  # stand-in for the slow work
        raise RuntimeError("The simulation was stopped.")
    return f"Simulation of {circuit} finished."
```

The application calls `stop.set()` on exit. The real simulation has to react by ending its child processes too.